Untrusted input should never supply the extra, undocumented parameters of a Claude API request built with the Anthropic Java SDK. Such a value is able to override one the client would set, a header for instance, and a name that the builder already holds may go out with two values. This security caution applies to the builder's `putAdditional` methods, among them `putAdditionalHeader()`, which are meant for trusted data only.